Claude in Chrome can run tasks in the background. The user starts a workflow and moves on, and Claude completes the tasks while the user's attention is elsewhere. Anthropic's extension also works with Claude Code, which connects development workflows to Chrome so that Claude can test and iterate alongside the developer.